**Q: Reading files and spawning processes in anthropic-sdk-typescript: which modules?**

The repository's contributor guide, CLAUDE.md, routes each through an internal module. Reach the file system through `src/internal/secure-fs/node.ts`, not through `fs`. eslint enforces this: the rule in `eslint.config.mjs` lists the files that still use `fs`, and a file comes off the list when it moves over. Start and signal processes through `src/internal/secure-process/node.ts`, not through `child_process` or `process.kill`. The rule for processes has a list of its own. The guide also warns that a `*Sync` call blocks the caller's event loop.